Three AI suppliers have sent paperwork to Ingrid, a procurement counsel, and each package looks different, so she wants a way to sort them. The vendor-ai-review skill in Anthropic's ai-governance-legal plugin (claude-for-legal repository) describes four forms that vendor AI terms take. A standalone AI agreement or AI addendum is the most structured. A vendor's universal terms of service may carry embedded AI provisions, which are often buried. An acceptable use policy tells the customer what it can't do and says nothing about what the vendor can do with the customer's data or outputs. The fourth form is a combination of master agreement, DPA (the data protection agreement) and AI addendum, which the skill calls common for serious enterprise AI vendors.